Deleting `import-bundles` from a user's application-data directory doesn't touch their export files, because Claude Desktop on third-party (3P) stores only unzipped copies there and builds the folder again at the next import. An administrator removes it in any form, be it folder, file, or link, leaving a link's target alone. The user must actually quit the app beforehand, since a closed window may not stop it, then open it and import the same file. Should the problem recur, the code and a diagnostic report go to the Anthropic representative. This procedure resolves `UNPACK_FOLDER_BLOCKED`.